**Q: How do I stop CLAUDE.md from loading in the Claude Agent SDK? Ideally I'd skip just the user-level one, but I'd like to know how to skip them all too.**

There are two controls with different reach.

To drop a single source, leave it out of `settingSources`, the option that decides which settings sources are loaded. Omitting `'user'` drops the user source, and omitting `'project'` drops the project source. Note that this removes the whole settings source, with its CLAUDE.md as one part of it, and not the CLAUDE.md alone.

To turn off every CLAUDE.md file, set `CLAUDE_CODE_DISABLE_CLAUDE_MDS=1` through the `env` option. In TypeScript, `env` replaces the inherited environment, so write `env: { ...process.env, CLAUDE_CODE_DISABLE_CLAUDE_MDS: "1" }`.